**The clock started before anyone opened the notice**

On a Thursday, the lone backend engineer at a pet-adoption chat service found a notice from Anthropic that had been created on Monday. She assumed she had a week from the day she read it, and planned to send a quick answer now and refine it later.

Both assumptions are wrong. The notice is a Safety Case, which lists flagged messages for the team to investigate. The 7 calendar days run from the case's `created_at`, so three of them were already gone. The answer is one request through the Safety Cases API (beta, part of the Compliance API), sent after the investigation. That request closes the Safety Case, and the response can't be changed afterward. Her correct order is to compute the deadline from `created_at`, finish investigating, and then send the final finding once.